**Q: Our Compliance API chat results began including conversations of a kind we hadn't seen before, around early October 2026. We changed nothing. What happened?**

The timing fits a change from October 8, 2026. On that date the Compliance API chat endpoints began also returning chats from the unified Claude experience. The addition was in beta for Claude Enterprise organizations, and it worked with the existing Compliance Access Key, so these chats could reach your results through the endpoints and key you already used. If your code makes assumptions about which chats those endpoints return, update it to account for chats from the unified Claude experience.